**Q: Two odd things since trying Claude Sonnet 5.6: my "reasoning" panel sits empty and then fills all at once, and one extraction call ended with `schema_enforcement_failed`. Bugs?**

Neither is a bug. Both are changes in Claude Sonnet 5.6 and Claude Opus 5.6.

The panel first. When you request thinking text with `display: "summarized"`, these two models deliver that text only when the thinking block ends. Your interface should expect nothing to display until the block is finished.

As for the extraction call, structured outputs and strict tools on Claude Opus 5.6 and Claude Sonnet 5.6 can stop with `schema_enforcement_failed`. Code that assumes every such request yields schema-conforming output needs a branch for that stop before it parses the result.